**Annotated sample: a latency report for a Claude API summarization service**

The entries below are invented to show the order and content of the sections. Notes are in italics.

**Today's speed.** Not measured yet.
*This line is filled from logs. With no logs, it says "not measured yet", and the timed runs measure current speed beside each change.*

**Results.** Configuration A is the best at no more than today's cost. Configuration B is the best within the cost limit. Both list seconds, quality, cost per task and runs. B meets the target and A misses it. Recommended: B, unless the target is relaxed.
*Two results lead whenever a paid lever was measured. A shows what comes with no added money, and the gap to B is what the added spending purchases. If A and B were the same configuration, the report would state that. The recommendation always names what would change it.*

**What was assumed.** Scope: the summarize endpoint. Wait and percentile: time to a finished summary, typical case. Quality bar, cost limit and platform as agreed with the owner. Baseline: place and time noted. Documentation pages opened: listed with dates.

**Where the time goes.** Mostly long visible output.

**What was tried.** An output shape (kept), fast mode (kept in B only), a shorter prompt (can't tell).
*Every option looked at appears with what happened to it.*

**What's left, and the next step.** Effort is untested.

*The code arrives separately as one diff per change, which lets each change's effect be told apart from the others.*